`merchant-mcp-server/`, in the `merchant-agent/managed-agents` directory of anthropics/commerce-agents, is the reference MCP server built over a `MerchantBackend`. It is the part that a deployment replaces. It starts with this command:

```bash
python merchant-agent/managed-agents/merchant-mcp-server/merchant_mcp_server.py
```

Once running, it serves `127.0.0.1:8201/mcp`. The hosted merchant agent on Managed Agents has to reach that address through an HTTPS tunnel or the business's gateway.